Auditing hundreds of thousands of messages is a task that arises when agents negotiate with people at volume. One company's recommended approach starts with logging everything. It then places a judge agent, a second agent that checks communications before sending, on each outbound message, and it uses Claude Code to sample the runs. This three-part practice comes from the team at Curative, the health insurer that built the provider-contracting agent Gwen on Claude.